Pre-authentication 0-click paths, which run before identity is established and without victim interaction, sit at the head of the ranking because exposure is the first sort key: the more boundaries a path is reachable before, the higher it goes. Items in the same tier are then sorted by how many sensitivity properties they have, and after that by complexity measures. This is how the early reachability audit of the Claude Security plugin's attack-surface-analysis skill orders its inventory.